**Q: Copyright terms in the Anthropic Rust SDK CLA?**

Section 2 (Grant of Copyright License) of the Individual Contributor License Agreement v2.2 for the Anthropic SDK for Rust has you grant a copyright license to two groups: Anthropic, PBC, and recipients of software that Anthropic, PBC distributes. The license is perpetual, worldwide, non-exclusive, no-charge, royalty-free and irrevocable, subject to the Agreement's terms and conditions. It lets the licensees reproduce your Contributions, prepare derivative works of them, publicly display them, publicly perform them, sublicense them, and distribute them, and those rights extend to such derivative works as well.